**Q: I combined a fixed rate with session churn in an MCP Inspector load test. The calls don't arrive evenly spaced and the summary shows `droppedSlots`. Why?**

**A:** Under `--load-churn`, where each worker connects, makes its calls, disconnects and starts over, `--load-rate` paces a session's turn with the connect included. A slow handshake therefore shifts calls off the even grid of start times that the rate defines, which explains the uneven spacing. Slots lost to failed or late connects are what show up as `droppedSlots`. To tell the two causes apart, open the `churn` block in the summary: `failed` counts the sessions that never opened, and `connectMs` shows how long connecting took, handshake included.